`orders.lookup`, `ant__orders`, `mcp__orders`, and `bash` all fail as identifiers for a custom tool in Claude Managed Agents (beta). The first contains a dot, and only letters, digits, underscores, and hyphens are allowed. The next two start with reserved prefixes, `ant__` and `mcp__`. The last collides with a built-in agent tool, as `read` would. An identifier longer than 128 characters, an empty one, or one already used on the same agent is also out. All of these rules govern the custom tool's `name` field.